**Altering what a `/command` receives in Claude Code**

Giving a slash command different arguments from a Claude Code mod involves two events. The change itself is made by returning `next({ ...e, args: newArgs })` from a JavaScript hook on `command.run`, where `e` is the event and `next` passes it on. After that, a hook that rewrites prompt text should leave commands alone. It can recognize one because `prompt.submit` sets `e.command`, a field available from Claude Code v2.1.299 onward.

```javascript
on('prompt.submit', async ($, e, next) => {
  if (e.command) return next(e)
  return next({ ...e, text: e.text.trim() })
})
```